To learn what a run in the Python Agent SDK (`claude-agent-sdk`) cost and how many tokens it used, read the final result message. It always has `subtype`, `duration_ms`, `duration_api_ms`, `is_error`, `num_turns` and `session_id`. It may also have values in `stop_reason`, `total_cost_usd`, `usage`, `result`, `structured_output`, `model_usage`, `permission_denials`, `deferred_tool_use`, `errors`, `api_error_status`, `uuid`, `terminal_reason` and `origin`, each of which is `None` by default. This message is an instance of the `ResultMessage` dataclass.

```python
def summarize(message):  # message is a ResultMessage
    print(message.session_id, message.num_turns, message.duration_ms)
    if message.total_cost_usd is not None:
        print(message.total_cost_usd)
```